**Q: I'm just getting started with Claude Managed Agents on Amazon Bedrock. The single S3 file I attached won't copy into the sandbox even though my path looks valid. Where am I supposed to put it?**

A well-formed path can still be the wrong destination. For an `s3_object` resource (one S3 object copied into the session's sandbox, in the beta Create Session request), two errors point at `mount_path`:

- `s3_copy_error` is raised if the session's tools cannot write to that path. Pick a location they can write to, such as one under `/mnt/workspace`.
- `mount_path_conflict_error` is raised if the path is on storage shared between sessions.

A destination like this follows the first piece of advice:

```json
"mount_path": "/mnt/workspace/orders.csv"
```

The path includes the file's name.